Next month, the identity team at a camping-gear rental company will cut the lifetime of model-proxy tokens from ten minutes to 75 seconds. The developer of the returns-processing agents asks whether anything must change first. On a self-hosted Claude Managed Agents server that uses `inference.provider: gateway` with `inference.credentials.supplier: oauth_exchange`, one value does.

`inference.credentials.renew_before` defaults to `90s` and has two effects. The server stops using a cached token that long before it expires and fetches another for the next model call. It also refuses any token whose validity is shorter than the value. A 75-second token falls under the default, so every one would be refused. The setting has to stay below the tokens' lifetime:

```yaml
inference:
  credentials:
    supplier: oauth_exchange
    renew_before: 20s
```

With `20s`, a 75-second token is accepted and is dropped from use 20 seconds before its expiry.